The IT lead at a game studio bought a provisioning tool that removes departing contractors from the studio's Claude workspaces. Its configuration has one credential field, for an API key, and it has no way to send an access token. Every removal is rejected.

Removing a workspace member (`DELETE /v1/organizations/workspaces/{workspace_id}/members/{user_id}`) counts as a sensitive action in the Claude Admin API because it changes who has access. API keys can't perform sensitive actions by default, but a tool that can't send an access token is one of the cases where an admin can make an exception.

An admin opens the Security page in the Claude Console at https://platform.claude.com/settings/security and turns on **Allow API keys to perform sensitive actions**. While it's on, someone who finds a leaked key can perform these actions too, so the studio should turn it off once nothing needs it.